`<Prompt Template>` tags open the meta-prompt that the Claude Cookbook's Python notebook on synthetic test data sends to Claude, and they enclose the user's own template. The meta-prompt, the prompt that requests a test case, then explains what the template's variables are and lists their names inside `<variables>` tags. The notebook substitutes real text for the two double-brace placeholders below before sending.

```
<Prompt Template>
{{PROMPT_TEMPLATE}}
</Prompt Template>
Your job is to construct a test case for the prompt template above. This template contains "variables", which are placeholders to be filled in later. In this case, the variables are:
<variables>
{{CONSTRUCT_VARIABLES_NAMES}}
</variables>
```